**One 404 and four 400s, all raised before generation**

When the Claude Messages API refuses a request on a server-held conversation with one of its coded errors, the model has not started, no tokens have been spent, and the stored history is untouched. This applies to message threads, a beta requiring `message-threads-2026-08-12` on every request. The lone 404 is `thread_not_found`. The status alone can't separate the other four, which all use 400: `thread_fingerprint_mismatch`, `thread_already_continued`, `thread_continue_in_flight` and `thread_unsupported_request`. Read the `error_code` to tell them apart.